**IP allowlist: setup and checking**

An IP allowlist, a beta feature for Claude organizations, is configured in settings by an organization admin or owner as a list of IP ranges. That single list applies to the whole organization. The Admin API can also change it, which lets you manage it from your own systems. On every covered request, Anthropic takes the request's public IP address, checks it against the list, and denies the request when the address isn't allowed.